**Typed our 12-digit AWS account ID into Anthropic's Verification Portal. What happens after Next, and how much power am I handing over?**

After you click **Next**, you answer the question **Which kind of AWS account is this?** The portal then shows the setup for that account, which an AWS account admin runs. The setup gives Anthropic a role named `AnthropicVerification`, and that role has a single permission: reading its own definition. Run the setup in the same account whose ID you entered and exactly as the portal shows it, because verification checks for exactly that setup.